`ANTHROPIC_FEDERATION_RULE_ID`, `ANTHROPIC_ORGANIZATION_ID`, `ANTHROPIC_SERVICE_ACCOUNT_ID`, `ANTHROPIC_WORKSPACE_ID` and `ANTHROPIC_IDENTITY_TOKEN_FILE` are the job-level settings for Workload Identity Federation (WIF), which lets GitHub Actions trade its OIDC token for a short-lived Claude API access token. They hold, in order, the rule ID (`fdrl_...`), the organization UUID, the service account ID (`svac_...`), the workspace ID (`wrkspc_...`) and the path of the token file. The workspace ID is required when the federation rule covers multiple workspaces.

```yaml
env:
  ANTHROPIC_FEDERATION_RULE_ID: fdrl_...
  ANTHROPIC_ORGANIZATION_ID: 00000000-0000-0000-0000-000000000000
  ANTHROPIC_SERVICE_ACCOUNT_ID: svac_...
  ANTHROPIC_WORKSPACE_ID: wrkspc_...
  ANTHROPIC_IDENTITY_TOKEN_FILE: /tmp/gha-jwt
```